Support staff for an online chess academy keep receiving the same report from coaches: the record button did nothing. The app's developer wants a log line that says why.

In the Zoom Meeting SDK for Windows, `StartRecording(startTime)` returns an `SDKError` code. The local-recording guide of the partner-built Zoom plugin, in Anthropic's knowledge-work-plugins repository, switches on five codes that cover success, missing permission, being unable to record now (possibly because the meeting hasn't started), a failed recording service, and no recording in progress. A default branch prints any other code. `g_recordController` is the app's `IMeetingRecordingController`.

```cpp
SDKError err = g_recordController->StartRecording(startTime);
switch (err) {
    case SDKERR_SUCCESS:
        std::cout << "Recording started" << std::endl;
        break;
    case SDKERR_NO_PERMISSION:
        std::cerr << "No permission to record" << std::endl;
        g_recordController->RequestLocalRecordingPrivilege();
        break;
    case SDKERR_WRONG_USAGE:
        std::cerr << "Cannot record now (meeting not started?)" << std::endl;
        break;
    case SDKERR_SERVICE_FAILED:
        std::cerr << "Recording service failed" << std::endl;
        break;
    case SDKERR_NO_RECORDING_IN_PROGRESS:
        std::cerr << "No recording in progress" << std::endl;
        break;
    default:
        std::cerr << "Error: " << err << std::endl;
}
```